**Preflight checklist before linking a Claude plan to a Claude Console organization**

Claude Max, Ultra, and Team plans include monthly credits for the Claude API, and you claim them by linking the plan to an organization in the Claude Console. Confirm each item before you make the link.

- [ ] **The plan qualifies today.** It is active and in good standing. If you are a new subscriber, 7 days have passed on an eligible plan.
- [ ] **You hold the right role on the plan.** On Max or Ultra, that means you are the subscriber. On Team, it means Primary Owner or Owner.
- [ ] **You hold the right role in the Console.** The same person needs Admin or Billing in the organization. If no organization exists yet, create one at platform.claude.com or during the claim flow.
- [ ] **The organization is the one you will build in.** A plan links to a single organization, an organization accepts credits from a single plan, and you can't switch the link yourself. A later change requires contacting support.
- [ ] **You are on claude.ai in a web browser.** This holds even when the plan was purchased through Claude for iOS or Claude for Android. Those purchases are eligible, but the claim happens on the web.
- [ ] **You are ready to accept the program terms.** Linking is the act of accepting them.

With every box checked, open **Settings > Billing** (Max or Ultra) or **Organization settings > Billing** (Team) and pick the organization in the **API credits** section.

If that section is missing, recheck the first item, because ineligible subscribers aren't shown API credits in settings. Contact support if you believe you qualify and still see nothing.